An automation technician watching a data merge start up sees Claude run a Python script before it reads any plant export, and she asks what it is looking for.

The data-consolidate skill in Anthropic's Claude for Manufacturing plugin tells Claude to find the plant setup first. The command is:

```
python3 -I <this skill's folder>/../../shared/scripts/plant_setup.py find
```

Claude is to run it from the task's own folder and never `cd` into the plugin. After the script runs, Claude does its `setup_page_first` step, then reads the profile at `profile_path` and any rate at `rates_path`, following `../../shared/replies.md`.

This lookup comes ahead of the skill's other inputs, such as ERP records and export files. What the technician saw is the instructed opening move: locate the setup, complete the setup page step, read the profile, and read the rate where there is one.